**Auditing an inherited codebase for retired Claude models and betas**

A developer who takes over a service untouched since early 2026 can begin by searching for two strings that stopped working in April 2026:

```bash
grep -rnE "claude-3-haiku-20240307|context-1m-2025-08-07" .
```

A match on `claude-3-haiku-20240307` means the code calls Claude Haiku 3. Anthropic retired that model on April 20, 2026, and every request to it has returned an error since. The recommended upgrade was Claude Haiku 4.5.

A match on `context-1m-2025-08-07` means the code opts in to the 1M token context window beta. That beta ended for Claude Sonnet 4.5 and Claude Sonnet 4 on April 30, 2026. The header then did nothing on those models, and a request larger than the standard 200k-token context window returned an error. The fix is a change of model: Claude Sonnet 4.6 and Claude Opus 4.6 were the migration targets, and both include a 1M window at standard pricing with no beta header, so the header can be deleted.

The audit may also turn up calls to Claude Opus 4.6 that the team wants to move forward. Claude Opus 4.7 launched on April 16, 2026 as Anthropic's most capable model at that time for complex reasoning and agentic coding, priced like Opus 4.6 at $5 / $25 USD per MTok (million tokens). It has an updated tokenizer and API breaking changes relative to Opus 4.6, so read the migration guides before swapping the model name.

For help with the edits, Claude Code bundles the Claude API skill, released on April 29, 2026. This open-source Agent Skill gives Claude up-to-date reference material on the Messages API and Claude Managed Agents across eight languages, and it is also in the Anthropic skills repository (github.com/anthropics/skills, `skills/claude-api`).